Sharing a saved prospect list with teams of reps in Common Room depends on a few decisions by the seller: the teams it serves, the owner field that matches records to reps, and whether it is pinned to each assignee's Home and to their "My segments". Neither pinning answer can be left out, because the tool needs both. With those in hand, Claude sets `personaIds`, `assignment`, `addToHome` and `addToMySegments`. The Common Room plugin's prospect skill describes this as setting up a team segment.